An aquarium-care assistant resends a long species guide on every turn, and its Python developer wants the API to explain why that repeated text sometimes stops being reused. Cache diagnostics fits: it compares a request with the previous one and reports where the two diverged. The feature's status is stable on the Claude API and on Claude Models on Google Cloud (Anthropic managed), yet in the Anthropic Python SDK the `diagnostics` argument is passed through the beta namespace. A normal call uses `client.beta.messages.create(...)`, and a streamed call uses `client.beta.messages.stream(...)`.

```python
import anthropic

client = anthropic.Anthropic()
SYSTEM = "You advise aquarium owners. <document>...</document>"

r1 = client.beta.messages.create(
    model="claude-opus-5-6",
    max_tokens=1024,
    cache_control={"type": "ephemeral"},
    system=SYSTEM,
    messages=[{"role": "user", "content": "Which fish suit a small tank?"}],
    diagnostics={"previous_message_id": None},
)
```

The streaming method takes the same `diagnostics` dictionary and is opened in a `with` block.